Since an elevator-technician support app switched to streamed replies from Claude Fable 5.2, its count of dropped reasoning has sat at zero. The handler gathers its statistics from the last event of each stream.

With the `thinking-binding-controls-2026-08-01` beta header, the Claude API reports `thinking` blocks that preserved thinking dropped or flagged in an array called `input_transformations`. On a streamed response, that array arrives at the beginning, on the `message` object of the `message_start` event. The final `message_delta` carries it again only after a server-side model fallback happened mid-stream, so a handler that looks only there sees nothing on ordinary streams. In Python, over parsed events:

```python
if event["type"] == "message_start":
    report = event["message"].get("input_transformations")
```

The handler can still check the final `message_delta` to cover the fallback case.